# Setting up a WKWebView in the Zoom plugin's virtual-agent skill

Anthropic's knowledge-work-plugins repository on GitHub contains a partner-built Zoom plugin for Claude, which helps with planning, building and debugging Zoom integrations. Its virtual-agent skill has an iOS concept page titled "iOS WKWebView Lifecycle", stored at `partner-built/zoom-plugin/skills/virtual-agent/ios/concepts/webview-lifecycle.md`. The page follows a WKWebView, the webview that an iOS app uses here to show the campaign URL, through seven ordered steps. The app creates the configuration, adds user scripts, registers message handlers, presents the webview with the campaign URL, processes callbacks, routes navigation, and removes the handlers at teardown.

The first four steps take the app from an empty start to a webview on screen.

Two objects come first. Step 1 creates a `WKWebViewConfiguration` and a `WKUserContentController`. Step 2 then adds user scripts, which cover two things: context injection and bridge handlers.

Step 3 has an explicit ordering condition. Its wording is "Register message handlers before navigation." The handlers are therefore in place before the webview navigates anywhere.

Step 4 brings the webview controller on screen with the campaign URL. The skill allows either pushing or presenting the controller, and both come after handler registration.

The campaign URL does not appear until the fourth step. By then the configuration, the user content controller, the user scripts and the message handlers have all been dealt with in steps 1 to 3.